**Q: Planning single sign-on for our Claude Enterprise org. How long do domain verification and SCIM take, and will users notice?**

For domain verification, which relies on DNS changes, budget 24–48 hours for global propagation. Many changes show up within 10 minutes, but plan around the longer window. For SCIM provisioning, the sync interval depends on your identity provider: Microsoft Entra ID pushes changes roughly every 40 minutes, while Okta syncs more often than that. Users will notice one thing. When you turn on single sign-on (SSO), existing users are forced to log out and log back in, so warn them before you enable it.